# Who wrote this result? Tool result events under async tools

In Claude Managed Agents, which is in beta, a custom tool call appears on the event stream as `agent.custom_tool_use`, and your client answers it with a `user.custom_tool_result` event. When a session has async tools turned on, the agent issues calls from short scripts that it writes and continues working while they run. That changes what a client can infer from the stream.

Position tells you little. A call's result need not follow the call directly, since messages and status changes can arrive between the two. The call's ID is what links them.

The `user.` prefix doesn't prove authorship either. Three parties can produce `user.custom_tool_result`: your client, the server when it closes a call (at an interrupt, for example), and a script.

One rule narrows things down. On the stream of the thread that made a call, that call gets one result event at most. Timing then gives a partial answer:

- **The result shows up before you send yours.** Someone else wrote it.
- **The result shows up after you send yours.** The call ID alone can't tell you whether it came from you, the server or a script.

Take a `deploy` call with event ID `E1`. Your code is still deploying when a `user.custom_tool_result` for `E1` arrives. You have sent nothing, so the event is not yours. If the server closed the call, it will ignore the result you send later, although your code keeps running.

A related caution applies to the agent's side of the stream: an `agent.message` event is not guaranteed for all of the agent's text, so a client shouldn't depend on receiving one.